**Q: My understanding is that if rfq-to-quote starts from an older part's model, that older model is left untouched. Have I got that right?**

Yes. That case is geometry path `B` in the `rfq-to-quote` skill of Claude for Manufacturing: a drawing plus the model of a different prior part. Claude opens the prior model, applies the drawing's changes and saves the result as a new document, and the prior model is never overwritten.

Path `C2`, a drawing on its own, is the normal case, and it builds the model from the drawing in a new document. Path B falls back to C2 in two situations: when the prior model is unavailable, or when the drawing's changes are not parameters of that model.